**I write applications against HANA and don't do admin work. Is the SAP HANA CLI plugin just for database administrators?**

It isn't limited to administrators. Developer tools form their own category among the eight in the SAP HANA CLI plugin for Claude Code, and they cover four things: CDS generation, code templates, test data, and HDI container management. The plugin's listing describes the underlying open-source hana-cli project as giving access to both database administration and development commands. One of its sample prompts is aimed squarely at developers: "Generate a CDS entity definition for my table". You type a request like that to Claude after setting up your SAP HANA connection credentials.